**`verify_changes` on a README: what comes back?**

*Python handler for Claude's text editor tool. Claude edits both `.py` files and Markdown. What will the sample verification helper return for each?*

A README gets "No checks defined for this file type", as does every path that doesn't end in `.py`. The helper:

```python
import ast

def verify_changes(file_path):
    """Run tests or checks after making changes."""
    try:
        # For Python files, check for syntax errors
        if file_path.endswith(".py"):
            with open(file_path, "rb") as f:
                ast.parse(f.read(), file_path)
            return "Syntax check passed"
        return "No checks defined for this file type"
    except (OSError, SyntaxError, ValueError) as e:
        return f"Verification failed: {e}"
```

A `.py` file is opened in binary mode (`"rb"`) and parsed. If parsing succeeds, you get "Syntax check passed". When an `OSError`, `SyntaxError` or `ValueError` is raised, the function returns `f"Verification failed: {e}"` with the exception text filled in. Those three strings are what your `str_replace_based_edit_tool` handler should expect from it.